**The `gateway/` and `egress-proxy/` directories**

`gateway/` holds the gateway code of the Claude Agent SDK Kubernetes hosting example in Anthropic's claude-cookbooks repository. `main.py` is the FastAPI app that routes and reaps, `k8s.py` covers pod lifecycle and the standby pool of warm pods, and `proxy.py` is the SSE (server-sent events) relay. The directory has its own `requirements.txt` and `Dockerfile`. Next to it, `egress-proxy/` contains an `nginx.conf` and a `Dockerfile`.

```
├── gateway/
│   ├── main.py                # FastAPI: route + reap
│   ├── k8s.py                 # pod lifecycle + standby pool
│   ├── proxy.py               # SSE relay
│   ├── requirements.txt
│   └── Dockerfile
├── egress-proxy/
│   ├── nginx.conf
│   └── Dockerfile
```